An administrator of a Claude Enterprise organization who wants the actual files of a particular plugin version can fetch them as a single `.zip`, identical to the stored copy. Each call retrieves one version of one Plugin. The path ends in `/content` and carries both IDs: `GET /v1/organizations/plugins/{plugin_id}/versions/{version}/content`. In Anthropic's Plugins API this operation is named Download Plugin Version Archive. Organizations on Claude Platform (Claude Console), and organizations that have HIPAA readiness turned on, cannot use it.